**Working Groups in Model Context Protocol governance (SEP-1302)**

SEP-1302 is a Standards Track proposal for the Model Context Protocol (MCP), created on 2025-08-05. It has reached Final status and is kept as a historical record, so later changes are not reflected in it, and the current specification and its changelog are authoritative. Among other things, it defines the Working Group (WG).

A Working Group exists to help the MCP community collaborate on one of three things: a specific SEP (a proposal such as SEP-1302 itself), a themed series of SEPs, or an officially endorsed Project. The proposal offers four examples: Registry, Inspector, Tool Filtering and Server Identity.

There are two ways for a WG to meet its expectations. The first is to make progress at least monthly towards one or more SEPs or spec-related implementations. The second is to hold maintenance responsibilities for a Project. Either one is enough. In both cases the group's Facilitator or Facilitators, the people who informally shepherd or speak for it, must answer when community moderators or maintainers ask for a status update.

The Working Group has a sibling, the Interest Group (IG), and the split reflects why people had been asking for gathering spaces. Some requests came from people who wanted to collaborate on a deliverable, and `search-tools` was one of these. Other requests, such as `enterprise`, came from people with common interests who wanted a sub-community but had no specific deliverables yet. SEP-1302 assigns the first motivation to Working Groups, which push solutions forward, and the second to Interest Groups, which collect problems through discussion.